**We've never been approved for Enterprise Frontier Safeguards at all. In what order do we go about getting to offer it to our Claude customers?**

Start by applying for Enterprise Frontier Safeguards (EFS) itself, since a company that isn't approved to use EFS applies for it first. Offering EFS to customers, which is in beta, needs Anthropic's approval as well. Ask your Anthropic account team about that approval, or contact the Anthropic sales team at https://claude.com/contact-sales if you have no account team.

On Amazon Bedrock, a dedicated guide covers applying and setup. If what you want is EFS for your own team's work with Claude, that is a separate path: getting EFS for your internal organization.